# Comparing Ways to Load and Run the Zoom Apps SDK

Two choices shape how a Zoom App starts: whether the SDK arrives by CDN script or by NPM import, and whether the page is open inside Zoom or in an ordinary browser. The comparisons below reflect the zoom-apps-sdk skill in the partner-built Zoom plugin, which lives in Anthropic's knowledge-work-plugins repository.

**CDN versus NPM**

| | CDN script | NPM import |
|---|---|---|
| Variable created | Global `window.zoomSdk` | Module-scoped variable |
| Name conflict | `let zoomSdk` causes a SyntaxError in Zoom's embedded browser | None |
| Correct form | `let sdk = window.zoomSdk;` | `import zoomSdk from '@zoom/appssdk';` |

**Zoom client versus regular browser**

Either way, the app opens with `config()`, passing `version: '0.16'` and a `capabilities` array of every API it will call. The response carries `runningContext`, `clientVersion` and `unsupportedApis`, which names the APIs this client version lacks support for. The SDK works only in the Zoom client, however. A regular browser still has `window.zoomSdk`, yet `sdk.config()` throws there. The skill's advice is always to use try/catch with a fallback interface and to add a 3-second timeout against a hanging SDK. A CDN version, where `showDemoMode()` renders the fallback, looks like this:

```javascript
let sdk = window.zoomSdk;

function showDemoMode() {
  document.body.innerHTML = '<h1>Preview Mode</h1><p>Open this app inside Zoom to use.</p>';
}

async function init() {
  try {
    const configResponse = await sdk.config({
      capabilities: ['shareApp', 'getMeetingContext', 'getUserContext'],
      version: '0.16'
    });
  } catch (error) {
    showDemoMode();
  }
}
```